**Q: Building our welcome email for newly marked EFS customers. Where do I generate the verification link to put in it?**

Leave it out. When your platform marks a customer as eligible for Enterprise Frontier Safeguards (EFS), Anthropic accepts that mark in place of its own verification. On Claude Platform, you don't create an EFS verification link for that customer, and you don't send one.

The Claude Console might still display a link to the Verification Portal (https://portal.anthropic.com) when you add or mark a user profile. That link isn't needed for a customer you marked, so it doesn't belong in the email either.